The single-run endpoint of Claude Managed Agents (beta) takes a deployment run ID in its path and returns that one record of a scheduled deployment's trigger attempt. One source for the ID is a `deployment_run` webhook event, whose `data.id` is the run ID. For a run identified as `drun_01abc124`, the general form and the concrete request are:

```
GET /v1/deployment_runs/{deployment_run_id}
GET /v1/deployment_runs/drun_01abc124
```